A quality engineer at a media company sees the same translation mistake reported in file after file during a language port, and he is tempted to correct each one by hand.

Anthropic's July 16, 2026 article on code migrations with Claude Code rules that out. In step 3 of its process, two adversarial reviewers with separate contexts evaluate the work of the implementer agents, and disagreement between the reviewers goes to a third agent. When a reviewer keeps catching the same mistake across files, the fix isn't per-file. One sentence is added to the rulebook, the document that tells agents how to translate, and the affected batch is regenerated. The rulebook keeps growing through this step, and the code never gets hand-patched against it. The article's core insight is that you fix the process that produced the code.